How many conditions will a user need? A logistics planner designing a shipment lookup cannot say in advance, since one search has a single condition and the next has four. She also wants people to choose how tables are combined and how numbers are summarized.

The data-explorer template of the Playground plugin for Claude Code addresses both needs. It guides playgrounds, which are self-contained HTML files with controls, a live preview and a copyable prompt.

For filter or condition rows, it recommends an Add button that creates a row of dropdowns plus an input. The example row has the form "WHERE column op value": a column, an operator and a value to compare against. Each click on Add gives her users another condition.

For join type or aggregation, the template recommends a dropdown per row. Its examples are INNER/LEFT/RIGHT for joins and COUNT/SUM/AVG for aggregation.